Because the product is a ferry-timetable updater with a friendly interface, its developer would like Claude's shell tool to be called "terminal helper" in the request, and she considers dropping the version string as clutter. The bash tool on the Claude API allows neither change.

A bash tool definition, the entry placed in the request's `tools` list, has two required fields. The `type` field holds the tool version, which is currently `bash_20250124`. The `name` field must be exactly `bash`. In Python the entry looks like this:

```python
tools=[{"type": "bash_20250124", "name": "bash"}]
```

She can still show "terminal helper" on her own screens, since that label lives in her application. What she sends to the API keeps both fields and the fixed name. When Claude requests a command, the `tool_use` block in its response also carries the name `bash`.